# Troubleshooting: Claude Code says another process is refreshing your login

**Symptom**

An interactive Claude Code session shows:

```text
Could not refresh your login because another Claude Code process is refreshing it (or exited mid-refresh) · Try again in a minute; if it keeps happening, close other Claude Code windows or sign in again with /login
```

In non-interactive mode (`claude -p`) and the Agent SDK, the text differs and the structured error code is `server_error`:

```text
Failed to refresh OAuth token: another Claude Code process is refreshing it or exited mid-refresh. This is usually transient; retry in a minute, and if it persists close other Claude Code processes or sign in again
```

**Cause**

Nothing rejected your login. The saved claude.ai login had expired and was due for renewal, and renewal is guarded by a refresh lock that Claude Code processes on one machine share. Either another process was holding that lock, or a process exited and left the lock behind. While this session waited, the refresh made no progress, so Claude Code stopped the request before it was sent.

**Fix, in order**

1. Wait a minute and try again. If a different process finishes the refresh first, this session picks up the renewed login.
2. When the message comes back repeatedly, close your other Claude Code windows and processes and retry.
3. When it still comes back and no other Claude Code process is running, run `/login`. A new sign-in doesn't wait on the refresh lock, so a lock left behind by an exited process doesn't hold it up.